**Q: I've built plenty of tool loops. For Claude's browser use tool, can I grab the first `tool_use` block, or fire all of them off concurrently for speed?**

Neither works for the browser use toolset (`browser_toolset_20260801`). Your executor, the code that drives the browser and produces tool results, has to walk through every `tool_use` block in `response.content`. A turn may hold several, so taking only the first leaves calls unanswered, and the Claude API rejects the next request when that happens.

Concurrency is also wrong here. Run the blocks one at a time, in the order they appear, because later calls usually depend on earlier ones. In a turn of `left_click`, `type` and `key`, the click selects the search box, the typing fills it, and the Enter key submits the query. Each step relies on the previous one having finished.